**Why a law school clinic plugin begins with an interview**

The legal-clinic plugin in Anthropic's claude-for-legal GitHub repository is built for law school clinics, where students supervised by clinical professors give free legal services to people who cannot afford representation. Its setup skill, cold-start-interview, describes these clinics as structurally capacity-constrained. A supervising professor manages 5–10 students, each student carries a handful of cases while juggling classes, and the whole workforce turns over every semester. The skill states that the plugin's job is to cut the time cost of the work around the lawyering, namely intake write-up, first drafts, research starting points and status updates. The intended result is that the same students and professor serve more clients, and students spend more time on analysis and strategy.

The cold-start interview is a one-time setup that records the clinic's practice areas, jurisdiction and supervision style and takes uploads of its handbook and rules. It is invoked as follows and accepts the arguments `--redo` and `--check-integrations`:

```
/legal-clinic:cold-start-interview
```

What the professor supplies is written to one context file, `~/.claude/plugins/config/claude-for-legal/legal-clinic/CLAUDE.md`, which includes the sections `## Who's using this` and `## Available integrations`. Every other skill in the plugin, and every student who onboards with the `/ramp` command, then works from the same understanding of how that particular clinic operates.

The interview's audience is the supervising professor. Students do not run it; `/ramp` is their entry point. If the person who starts the interview is not the supervising attorney, the skill tells Claude to stop and redirect them.